Mei's support router asks Claude to "reply in JSON only." Her code strips any introductory sentence from the reply, tries to parse what remains, and calls the API again when parsing fails. Both the introduction and the retry cost her users time.

Structured outputs on the Claude API replace that workaround. A prompt only asks for a shape, while structured outputs enforce one by constraining the response to a JSON schema. Mei sends her schema in `output_config.format`, and the reply is then only the JSON. Latency drops for two reasons: the model has no preamble to generate, and there is no retry for output that fails to parse.

She should expect the first request with a new schema to take longer, because the API has to turn the schema into rules that limit what the model can write. Those rules stay cached for 24 hours after their last use.